Chen administers cloud accounts for a chain of veterinary clinics. A developer asks what secrets she needs in order to read the revision history of their Claude Managed Agents agent on Amazon Bedrock from a terminal.

The answer is AWS credentials. Anthropic's curl example for the beta List Agent Versions endpoint on Amazon Bedrock (`GET /anthropic/v1/agents/{agent_id}/versions`) authenticates with AWS SigV4 request signing, using three options:

```bash
--aws-sigv4 "aws:amz:$AWS_REGION:bedrock" \
--user "$AWS_ACCESS_KEY_ID:$AWS_SECRET_ACCESS_KEY" \
-H "x-amz-security-token: $AWS_SESSION_TOKEN"
```

The `--aws-sigv4` option names the Region and `bedrock`. The `--user` option joins the access key ID and the secret access key with a colon. The session token travels in the `x-amz-security-token` header. Chen supplies values for those three credential variables and the Region, and the developer adds the options to her curl command.